Some PDFs let a person click into a box and type, while others are flat pages with printed lines. A school secretary handing an enrolment form to Claude does not know which kind she has. The pdf skill of the research-agent demo in anthropics/claude-agent-sdk-demos settles this first. Its FORMS.md file tells Claude to begin any form-filling task by checking whether the PDF has fillable form fields, using this command run from the directory that contains FORMS.md:

```
python scripts/check_fillable_fields <file.pdf>
```

The result decides the path. If the enrolment form has fillable fields, Claude follows the "Fillable fields" instructions, which extract the fields and set their values. If it has none, Claude follows the "Non-fillable fields" instructions, which locate the entry areas visually and add the data as text annotations.